Discovery mode stays usable whichever token version Microsoft Entra issues, since the v1.0 and v2.0 issuer URLs share one JWKS (JSON Web Key Set). The URL itself is not interchangeable in Workload Identity Federation for the Claude API: the federation issuer must be registered exactly as the token's `iss` claim carries it. v2.0 tokens use `https://login.microsoftonline.com/<TENANT_ID>/v2.0`. For v1.0 tokens, register `https://sts.windows.net/<TENANT_ID>/` as the `issuer_url`.